A travel-deals newsletter needs today's hotel rates in every issue. Its developer reused an agent definition written for code review, which had web access switched off, so the agent cannot look the rates up. In Claude Managed Agents, a job that reads live web data such as current prices needs an agent with `web_search` and `web_fetch` set to `enabled: true`. Both are tools in the built-in `agent_toolset_20260401` toolset, toggled by name in its `configs` list, as the Python SDK call shows. If the environment uses `limited` networking, the hotel sites must also be listed in `allowed_hosts` for those tools to reach them.

```python
agent = client.beta.agents.create(
    name="Rate Researcher",
    model="claude-opus-5-6",
    tools=[{
        "type": "agent_toolset_20260401",
        "default_config": {"permission_policy": {"type": "auto"}},
        "configs": [
            {"name": "web_fetch", "enabled": True},
            {"name": "web_search", "enabled": True},
        ],
    }],
)
```